Some enterprise environments require the client to authenticate with a certificate, an arrangement called mutual TLS or mTLS. Claude Code supports it once it knows where the certificate and its private key are stored, plus a passphrase if the key is encrypted. Give the certificate path in `CLAUDE_CODE_CLIENT_CERT` and the key path in `CLAUDE_CODE_CLIENT_KEY`, adding `CLAUDE_CODE_CLIENT_KEY_PASSPHRASE` only for an encrypted key:

```bash
# Client certificate
export CLAUDE_CODE_CLIENT_CERT=/path/to/client-cert.pem
# Private key
export CLAUDE_CODE_CLIENT_KEY=/path/to/client-key.pem
# Passphrase, for an encrypted key
export CLAUDE_CODE_CLIENT_KEY_PASSPHRASE="your-passphrase"
```